**Upgrade checklist: SDK versions for session-scoped file listing**

Applications that collect output files from Claude Managed Agents (beta) sessions filter the Files API list call with `scope_id`, set to the session ID. Check the following items when such an application runs on pinned dependencies.

**Minimum versions.** Older releases do not type `scope_id`.

| Language | Package | Required version |
|---|---|---|
| TypeScript | `@anthropic-ai/sdk` | >= 0.88.0 |
| Python | `anthropic` | >= 0.92.0 |

**The header is still your job after upgrading.** A `scope_id` filter needs the `managed-agents-2026-04-01` beta header, and `client.beta.files` does not supply it. State it in the call (TypeScript):

```ts
client.beta.files.list({
  scope_id: session.id,
  betas: ["managed-agents-2026-04-01"],
})
```

Code that skips the SDK uses the query `?scope_id=<session_id>` together with `anthropic-beta: managed-agents-2026-04-01`.

**Existing upload and download code can stay where it is.** Passing that header is the only reason the list call sits in the `beta` namespace. Calls that upload or download through `client.files` work too, so they need no move.

**If the upgrade has to wait.** There is a stopgap for an older SDK, and it also applies when the endpoint returns an error. Send a follow-up `user.message` that asks the agent to `read` each file under `/mnt/session/outputs/` and return the contents. The bodies stream back as `agent.message` text. Only text files can be retrieved this way, and the contents cost output tokens, so schedule the upgrade and treat this route as temporary.